A plant controller wants to check a weekly total on the brief version of the morning page. He needs to know which day the week starts on, where the month begins counting, and where the underlying values are written down.

In Anthropic's Claude for Manufacturing plugin, the morning-plant-pulse skill's compute engine, `pulse_compute.py`, writes two files for the short Operations page. The first, `periods.json`, holds three roll-ups for every production day: Day, Week and Month-to-date. The week runs Monday to Sunday. The roll-ups carry their partial marking. The second file, `figures-short-page.csv`, holds every value in those roll-ups, so the controller's weekly total has its value there. The script `render_short.py` reads both files, and the full Operations page does not need either one.